**Project tag access and tag key creation**

Project tag access and an existing tag key are both needed for a Usage and Cost Analytics API report grouped by project tag (beta). Without access, the organization receives a `400` error; the support article "Track spend by cost code with project tags" explains who has access. Grouping by a key that the organization hasn't created also returns `400`. To rule that out, compare the key in the request with the tag's name at https://claude.ai/admin-settings/tags.